**What a good retrieved passage looks like**

A passage pulled from a document and inserted into a prompt is useful when its content belongs together in meaning and when it carries enough context to inform the answer. Producing pieces with that semantic coherence and meaningful context is the stated goal of text chunking, the document-splitting step in Retrieval Augmented Generation (RAG). Developers building RAG with Claude on Google Cloud's Vertex AI can judge a chunking strategy against those two qualities.